**`"block"` and `"continue"` values of `onFailure`**

`onFailure` on a `command` or `http` `PreToolUse` hook decides what happens to a tool call from code when the hook gives no decision. On Claude Code v2.1.329 or later, in experimental Code Mode (Claude writes JavaScript that makes tool calls), the two values work as follows.

```json
"onFailure": "block"
```

This refuses the call, whether the hook times out or fails another way.

```json
"onFailure": "continue"
```

This sends the call on to permission checks in both of those cases.